**GitHub proxy in Claude Tag**

The GitHub proxy is a separate proxy that handles GitHub API requests and git operations in an Anthropic-hosted Claude Tag environment. Since that traffic goes through it, domain entries, connectors, and the environment's network access setting don't govern those requests. The proxy limits them to the repositories granted to the channel, with one exception: git may still be able to clone public repositories that weren't granted. Sessions behind a self-hosted Agent Proxy have their own git and GitHub limits to check.